**Apply Changes, Save & Restart and checking the Google Cloud connection**

**Apply Changes** begins a connection check that works with any **Credential kind** in Claude Desktop on 3P on Google Cloud's Agent Platform (the **Vertex AI** provider):

1. Click **Apply Changes** in the in-app configuration window.
2. Click **Save & Restart**, or **Relaunch now** if the changes are already saved.
3. For **Interactive sign-in** or **Workforce Identity**, click **Sign in with Google Cloud** after the relaunch and finish signing in.
4. Send a message. A reply from Claude confirms the connection.